A renewals specialist learns that the person who pushed hardest for her product at a customer account has just taken a role at another company. She would like to sell there too, but she is unsure how to bring it up. The formats guide of the compose-outreach skill, in the Common Room plugin from Anthropic's knowledge-work-plugins repository, has a tone entry for a champion job change, a champion being that kind of supporter inside an account. It calls for a warm, congratulatory tone, and it describes the approach as "Celebrate them, then gently explore new opportunity". The order matters in that wording. Her message begins with congratulations on the move, and only afterward does it gently raise whether there is an opportunity at the new company.